**Four Misconceptions About Claude Managed Agents, Corrected**

**"Claude runs inside my container."** It does not. The agent loop, meaning Claude together with its tool calls, runs on Anthropic's orchestration layer. The container is an isolated compute instance where the tools execute: bash, file operations and code. The loop reaches the container only by making tool calls against it.

**"Polling the status will show me errors."** A session, the stateful interaction with an agent, has four status values: `rescheduling`, `running`, `idle` and `terminated`. None of them is an error status. Errors arrive as `session.error` events, so a client has to read the session's event stream to see them.

**"If it says `terminated`, the job failed."** The status means that the session has ended, irreversibly, and can no longer be used. A session reaches it on completion as well as after an unrecoverable error. Fetching the session tells you which of the two took place.

**"I have to hold my message until the agent goes quiet."** Events can be sent while the session is `running` as well as when it is `idle`, and messages are queued and processed in order. Two situations narrow this rule. A session waiting on you (`stop_reason: requires_action`) or paused at its budget (`budget_reached`) accepts only settle events, which resolve work already in progress: `user.tool_confirmation`, `user.tool_result`, `user.custom_tool_result` and `user.interrupt`. When async tools are in use, a session that is waiting on you will usually take a `user.message` too.